Getting MCP (Model Context Protocol) servers working for Claude Code in a dev container involves the image, the network, and the repository. The Dockerfile installs whatever binaries local stdio servers require. The network allowlist gains the domains of any remote servers. The server definitions themselves use project scope, so they are committed together with the container configuration in a file at the repository root named `.mcp.json`.